# Sequential, Parallel and Evaluator-Optimizer Compared

Anthropic said in a March 5, 2026 article on agent workflow patterns that its work with dozens of teams building AI agents pointed to three patterns covering the vast majority of production use cases. Choosing the wrong one, it warned, costs latency, tokens, or reliability. The table summarizes Anthropic's account of each.

| | Sequential | Parallel | Evaluator-optimizer |
|---|---|---|---|
| Purpose | Executing tasks in a fixed order | Running independent tasks across agents simultaneously | Refining outputs iteratively |
| Problem solved | Step B needs step A's output | Independent tasks are slow when done one at a time | First-draft quality isn't good enough |
| Tradeoff | Added latency | Higher cost, plus the need for an aggregation strategy | Multiplied token usage and added iteration time |
| Possible benefit | Better accuracy | Faster completion | Better outputs through structured feedback loops |

Work moves differently through the first two. In a sequential workflow, the agents at each stage process inputs, make decisions, call tools as needed, and pass results to the next stage. Each step waits for the one before it, which explains the latency, while the accuracy gain can come from each agent concentrating on a single subtask. Parallel agents hand nothing to one another. They run at once, and their outputs are aggregated or synthesized afterward, an arrangement resembling fan-out/fan-in in distributed systems. The extra cost comes from multiple concurrent API calls.

For evaluator-optimizer workflows, Anthropic names technical documentation, customer communications, and code generation against specific standards as fitting uses.

The three are not exclusive. Anthropic calls them building blocks rather than rigid templates, often combined or nested as requirements change.